**How to make your first custom widget in Claude for iOS**

Claude for iOS can build a widget that you describe in a chat, and you can then place it on the Home Screen of an iPhone or iPad. These custom widgets are in beta on the Pro, Max, and Ultra plans. They are separate from the Claude widget that starts a new chat, dictation, or a photo.

*Check your device.* You need the latest version of the Claude app and iOS 26.4 or iPadOS 26.4 or later. On older versions, Widgets isn't in the Add Widget list. The extra large size needs an iPhone with iOS 27.

*Make the widget.* Ask for it in a chat, for example, "Make me a water tracker widget." You can also start from a template in Settings > Widgets in the Claude app. An incognito chat can't make a widget. Claude makes the best widgets with the newest Opus or Sonnet model.

*Add it to the Home Screen.*

1. Open the Claude app once so that the device gets the widget.
2. Touch and hold the Home Screen, then tap "Edit."
3. Tap "Add Widget."
4. Choose Claude, then swipe to Widgets in the size you want.
5. Tap "Add Widget." A sheet opens.
6. Tap "Choose," then tap your widget.
7. Tap outside the sheet to close it.